**Starting work the moment a build finishes**

Theo, a mobile developer, kicks off long builds and keeps checking back so he can tell Claude Code when to continue. He wants Claude to pick up the work while he is in a meeting.

MCP events in Claude Code cover this. If a connected MCP (Model Context Protocol) server offers events, such as a finished build, Claude can subscribe to one and start working when it arrives. The feature requires Claude Code v2.1.345 or later. It is in public beta and may change.

Theo should subscribe only to events from servers he trusts. An event can contain text that other people wrote to steer Claude, which is called prompt injection, among other risks. Claude can act on an event with Theo's current permissions while he is away from the keyboard.